**Version byte: the channel for format changes**

The version byte opens every leaf entry in the Access Transparency transparency log (beta, Claude Compliance API). Any new field, new event type, or changed rule arrives under a new value of this byte. Code that reads raw entries, such as those in an entry bundle, rejects a byte it does not know and any `type` outside the two Access Transparency types. A Python check for a reader that knows `0x01` and `0x02`:

```python
import json

def check(entry: bytes) -> None:
    if entry[0] not in (0x01, 0x02):
        raise ValueError("unknown version")
    if json.loads(entry[1:])["type"] not in ("anthropic_access", "cmek_preserve"):
        raise ValueError("unexpected type")
```